A new financial planner can't get Claude for Excel to answer, although his teammates can. He sees an authentication failure. The company uses a direct-cloud connection for the Claude for M365 add-ins, meaning the add-in calls the cloud provider itself with no LLM gateway in between.

A 401 error means the auth token is invalid or expired. For direct-cloud connections, the administrator verifies each of these:

- The user's Microsoft Entra ID account is in the assigned group.
- The account is assigned to the enterprise application, if that application requires assignment.
- The OIDC trust or OAuth client is configured correctly.

Bedrock direct uses an IAM OIDC identity provider and role that trust Entra ID tokens, and Vertex AI direct uses a Google OAuth client. These checks come before logging out, which deletes saved Outlook conversations.